To revise only the instructions of a multi-file skill in Claude Desktop for Claude for Government while keeping its other files untouched, upload a new `SKILL.md` or save the version that Claude rewrites in Chat. Swapping out the whole skill is a different operation with a risk attached: every existing file missing from the replacement gets deleted. That full replacement happens with a `.skill` or `.zip` file containing several files.